Which version of the Claude API does a Rust program talk to when it creates a message through Anthropic's SDK? The question always has an answer, because no Claude API request goes without an API version. For the current release of the Anthropic Rust SDK, which is in beta, the value is `2026-10-21`. The call below carries it even though the code never mentions a version:

```rust
let params = MessageCreateParams::builder()
    .model(Model::ClaudeOpus5_6)
    .max_tokens(1024)
    .messages([MessageParam::user("Hello, Claude")])
    .build();
let message = client.messages().create(params).await?;
```